**About to set `always_ask` on a custom tool that our self-hosted Managed Agents worker serves. Anything to do first?**

Yes: upgrade the SDK that serves the tool. That step comes before you set either `always_ask` or `auto` on a custom tool in Claude Managed Agents.

In a self-hosted sandbox (an environment with `config.type: "self_hosted"`), the agent loop stays on Anthropic's orchestration layer while tool execution happens on infrastructure you control. The SDK to upgrade is therefore the one in the process that serves the custom tool. Do the work in this order: update that SDK first, then change the tool's setting to `auto` or `always_ask`.